**Q: New campaign launched four days ago. Will the Small Business plugin's ad-manager skill judge it and move budget to it?**

A: Not yet, under the diagnostics reference of that skill in Anthropic's plugin. A brand-new campaign needs at least 7 days before it is judged, because platforms need a learning period. Shifting budget between campaigns needs 30 days of both running. Below those thresholds, the skill tells Claude to say the data is not enough, describe what it looks like so far, and state what it would want before changing anything. The reference's sample wording is: "Two weeks and 9 leads is not enough to call this. Here's what it looks like so far, and what I'd want before changing anything."